A widening distance between what financial services teams must deliver and what their present tools let them do is the starting point of Anthropic's case for AI agents in finance. Most such teams, Anthropic argues, are "drowning in manual work" while customers expect more of them. This argument opens "Why financial services institutions need AI agents (now)", which is Chapter 02 of Anthropic's financial services guide to building autonomous AI agents.